The `state` check and the `iss` check come first when `auth.claude.com` sends a browser to your redirect URI in Linked billing (Claude Platform OAuth, beta). `state` must equal the value that your back end stored for this approval, which shows that the same browser came back. `iss` must be `https://identity.anthropic.com/users`, which shows that Claude sent the callback. Stop if either is absent or differs. After both pass, look for an `error` parameter in place of a code: it means that no connection was made.